**Two MD5 values for one Claude-generated file**

The Claude Compliance API exposes MD5 hashes in two places for files that the assistant produces through tool use. A hash of the stored file, in lowercase hex and null if none is available, is the `md5` field from `GET /v1/compliance/apps/chats/generated-files/{claude_gen_file_id}`. A hash of precisely the bytes that were served, in base64 following RFC 1864, arrives with the download from the sibling `/content` endpoint. That second value is the `Content-MD5` header.